A price of $15 per month gets a verified lab a Premium seat with 5x usage limits, while a Standard seat costs the lab nothing. Anthropic set this pricing for one year when it announced the offer on Aug 27, 2026. The free Standard tier and the $15 Premium tier make up the Claude Team plan for scientists.